Redesigned Claude projects can reach usage limits faster, a warning Anthropic included in its September 17, 2026 announcement. The reason is that a project can run several threads at once and each thread is a full Claude Code session. Users can check project-specific usage, and they can select the model and effort levels used by the coordinator chat, which directs the work, as well as by the worker threads.